**`claude setup-token`**

`claude setup-token` generates a one-year OAuth token for Claude Code. It is intended for CI pipelines, scripts, and other environments where interactive browser login isn't available.

```bash
claude setup-token
```

The token authenticates with your claude.ai account, and it requires a plan that includes Claude Code, such as Pro, Max, Ultra, Team, or Enterprise. Claude Code reads it from the `CLAUDE_CODE_OAUTH_TOKEN` environment variable, except in bare mode.